**The whole reason we're federating to the Claude API is to stop storing secrets. Haven't I just moved the secret over to Okta?**

Only if you choose a client secret. With Workload Identity Federation, your workload first authenticates to Okta as a service app, then exchanges Okta's JWT for a short-lived Anthropic access token. To keep a shared secret out of that first step, set the app's client authentication to **Public key / Private key** (`private_key_jwt`) and register the workload's public JWK with Okta. The workload then sends a client assertion JWT signed with the app's private key.

A client secret remains an allowed alternative, on the condition that your environment can store one securely.